Whose Asana access does Claude use when someone in a channel asks it to file a task? It uses its own, and no person's credential is involved. This is how the Asana connector for Claude Tag works: the admin supplies a personal access token from an Asana seat set aside for Claude, and Claude connects to Asana with that token.